**Code review: a Go utility that uploads a report and lists message batches**

The pull request below uses the Anthropic Go SDK. `report` is a string holding JSON.

```go
meta, err := client.Files.Upload(ctx, anthropic.FileUploadParams{
	File: strings.NewReader(report),
})
// ...
page, err := client.Messages.Batches.List(ctx, anthropic.MessageBatchListParams{
	Limit: anthropic.Int(20),
})
for _, batch := range page.Data {
	fmt.Println(batch.ID)
}
```

**Comment 1: the upload has no name.** The `File` field accepts any `io.Reader`, so this compiles. The SDK fills in a file name only for readers offering `Filename()` or `Name()`, and otherwise leaves it blank. A handle from `os.Open()` would have qualified through `Name()`, contributing the path segment after its last `/`, but this bare string reader supplies nothing.

**Comment 2: the content type is generic.** Without a `ContentType()` method on the reader, the multipart part is labeled `application/octet-stream`. Both issues are solved by `anthropic.File()`, whose arguments are reader, name and type:

```go
meta, err := client.Files.Upload(ctx, anthropic.FileUploadParams{
	File: anthropic.File(strings.NewReader(report), "report.json", "application/json"),
})
if err != nil {
	panic(err)
}
fmt.Println(meta.ID)
```

**Comment 3: only the first page is printed.** `.List()` retrieves one page, exposed in `page.Data`; reaching the next one takes a call to `page.GetNextPage()`. Since the utility is meant to show every batch, `.ListAutoPaging()` fits better because it requests further pages on its own:

```go
iter := client.Messages.Batches.ListAutoPaging(ctx, anthropic.MessageBatchListParams{
	Limit: anthropic.Int(20),
})
for iter.Next() {
	fmt.Println(iter.Current().ID)
}
if err := iter.Err(); err != nil {
	panic(err.Error())
}
```

**Comment 4: errors.** The original reads `page.Data` without examining `err`. The revision checks `iter.Err()` once the loop ends.